Opting in to an Agent Skills feature that is in beta means passing its beta name: `Betas` in C# and Go, `.addBeta()` in Java, `.add_beta()` in Rust, and `betas` otherwise. This applies to Claude SDK releases that have stopped sending `skills-2025-10-02`, for example TypeScript SDK 0.122.0 onward. Responses there have the shapes of `client.skills` but are typed `BetaSkill`, `BetaSkillVersion`, `BetaDeletedSkill`, and `BetaDeletedSkillVersion`, with PHP using `SkillVersion` and `DeletedSkillVersion` for the version types. The namespace that works this way is `client.beta.skills`.